**Trimming a Claude eval to its discriminating cases**

Trimming to the discriminating cases shrinks a Claude eval's input set to the cases that carry information. The cases from the pilot (the initial trial run) are ranked by signal, and the top K are kept. Signal means cross-rep score variance (how much a case's score moves across repetitions), distance from the median, and judge disagreement. Cases that always pass or always fail tell nothing from round to round.